`Converse` is one of the two APIs that Amazon Bedrock's `bedrock-runtime` endpoint offers for calling Claude models, and `InvokeModel` is the other. Both work with AWS event-stream encoding. Neither one is the SSE-streaming interface, which belongs to a separate Bedrock endpoint named `bedrock-mantle`. An application written against `Converse` or `InvokeModel` is therefore a `bedrock-runtime` integration.